**Why a turn that wrote 187,360 tokens showed "0.0% of input prompt cached (3 tokens)"**

The first turn of the multi-turn Claude API run in the Claude Cookbook prompt caching tutorial of August 14, 2024, using `claude-sonnet-4-5`, wrote 187,360 tokens to the cache yet printed a total of only 3 tokens. The reason is the Python calculation: cache reads are divided by regular input plus cache reads, then multiplied by 100, while cache writes (`cache_creation_input_tokens`) stay out of the denominator. Written with the `usage` field names, the result stored as `percentage_cached` is:

```
cache_read_input_tokens / (input_tokens + cache_read_input_tokens) * 100
```